A code artifact, such as a Claude Docs document, outlives the deletion of its chat in Claude Enterprise, even though the chat's non-code artifacts disappear with it. Getting rid of that artifact takes its own deletion. No extra delete permission is required: the Enterprise Admin API key scope used for the chat, `delete:compliance_user_data`, also deletes code artifacts, project documents, projects, and files, provided the Compliance API is on.